**`find-message` fails after upgrading. Self-hosted Claude Managed Agents 0.20.0. Fix?**

You're most likely running the old admin CLI. Its `find-message` command stopped working with release 0.20.0, as one of several things that worked in 0.18.0 and fail on the newer release.

The replacement is `cma-server-admin`, which ships in the new release's archive, the `.tar.gz` file that you extracted for the upgrade. Use it from there, and update any scripts or runbooks that still call the old admin CLI's `find-message` command.